An application that saves conversations created under one account and sends them again under another is the only kind affected by where thinking blocks came from. Both conditions have to hold: the conversation is stored, and the replay goes through a different account. Without that combination, a developer can ignore the Claude Haiku 5.5 rule that limits `thinking` blocks to the producing account or an account linked to it.